Priya runs a two-person marketing agency on GoHighLevel. Automations are only part of her day; she also works with invoices, calendars and social posts, and she wonders whether a plugin named for workflows would help with any of that.

According to its Claude marketplace listing, Workflow Builder for GoHighLevel reaches further than its name suggests. The plugin includes a connector called Makebox Ghl, which connects to mcp.makebox.ai. The listing says users get all MakeBox tools for GoHighLevel, not only workflows: more than 700 actions for contacts, conversations, calendars, deals, invoices, emails, social posts, AI agents and more. For Priya's requests outside workflows, the relevant skill is more-gohighlevel-tools, which reads or changes other parts of GoHighLevel and can show everything MakeBox can do there.